Zero data retention (ZDR) does not cover every Claude Platform feature. One that falls outside it is the research preview for calling Model Context Protocol (MCP) servers in a private network from Claude Managed Agents or the Messages API. That feature, marked not eligible for ZDR and tied to the beta header `mcp-client-2026-11-21`, is MCP tunnels.